**Showing Claude a remote picture through a custom tool**

Suppose a tool knows the web address of a chart and should return the chart itself to Claude. The handler has to download the file, take the bytes from the response, and encode them as base64 first. The reason is the shape of the Claude Agent SDK's `image` block, which offers nowhere to put an address and transports the picture's bytes inline within the tool result's `content` array.